MCP sign-ins that Claude starts in Claude Code, Anthropic's agentic coding tool, finish from the user's browser again as of version 2.1.354. The previous release, 2.1.353, had added a second question inside Claude Code for these sign-ins. Version 2.1.354 lets the sign-in complete without that second question.